The client ID of an OAuth app for signing in with Claude (beta) appears on the app's page in the Claude Console once the app has been created. It's a public value, and you copy it from there. The next setup task is on the **Appearance** tab: add the app's homepage, click **Save changes**, and then upload the logo.